**Q: Character splitting feels too crude, and NLP grouping feels like overkill. Could I just keep whole sentences together? Python example welcome.**

Sentence-based chunking does that, and it is a practical middle ground for RAG (Retrieval Augmented Generation) pipelines on the Claude API. A regular expression splits the text into sentences, which are then grouped into chunks with optional overlap. The defaults are 5 sentences per chunk and 1 sentence of overlap:

```python
import re

def chunk_by_sentence(text, max_sentences_per_chunk=5, overlap_sentences=1):
    sentences = re.split(r"(?<=[.!?])\s+", text)
    chunks = []
    start_idx = 0
    while start_idx < len(sentences):
        end_idx = min(start_idx + max_sentences_per_chunk, len(sentences))
        current_chunk = sentences[start_idx:end_idx]
        chunks.append(" ".join(current_chunk))
        start_idx += max_sentences_per_chunk - overlap_sentences
        if start_idx < 0:
            start_idx = 0
    return chunks
```

The pattern splits on whitespace that follows `.`, `!` or `?`. With the defaults, each chunk starts four sentences after the previous one.